**Diff previews for shell edits, steadier pipes**

A diff preview shows how a file changes, and Claude Code extended that view to edits made by a shell command: on January 7, 2026, version 2.1.0 started displaying `sed` in-place edit commands as file edits. Sending text into Claude Code through a pipe, as in `cat refactor.md | claude`, also became more reliable in that release.